**Result rows with no token counts or timings**

A developer opens a round's `results.jsonl` during eval hill-climbing with `/claude-api hillclimb` and notices that the rows have no `usage` field and no `latency_s` field. The cost and latency columns depend on those fields, so whatever the columns show says nothing about the change being tested. The same verdict applies when a row displays `$0.00` or `0.0s`. Each of these cases is classed as a runner bug, meaning a defect in the program that runs the eval cases.